A network timeout hits a veterinary-invoice explainer just as it disconnects a clinic from Claude billing. The retry returns success with nothing listed, and the developer wonders whether the first attempt went through.

The Claude Platform OAuth (beta) revocation endpoint answers HTTP 200 and names the connections that this request ended:

```json
{
  "revoked_connection_ids": ["ocon_01HV9Z"]
}
```

An empty array has several possible causes, and the response doesn't say which applies. The token or ID may be unknown or belong to another app. The connection may already have ended, as it would have if the timed-out attempt succeeded. Or the request ended a token but no connection. So the status code alone proves little: an ID in `revoked_connection_ids` shows that this request ended that connection, while an empty list also fits a mistyped ID.